**Q: There's a user ID in my Security posture results for a sign-off that predates my Compliance API key. Is that supposed to be visible?**

Yes. The field is `attested_by`, and it gives the user ID of the person who made the attestation, the recorded statement about a control on the claude.ai Security posture page. It covers attestations made before you had access.

Your key can read it because it holds either `read:org_audit` or both `read:compliance_org_data` and `read:compliance_user_data`. Don't count on the field everywhere: it is readable only where the results endpoint returns it.

Treat the ID as personal data. Copies that you keep outlive the person's membership in the organization, and the people who attest should be told before you collect it.